**Q: My new custom detekt rule for anthropic-sdk-java is written, registered and has its default config entry. Where do I switch it on for the SDK, and where do exclusions go?**

Both happen in `config/detekt/detekt.yml`. Enable the rule under the `anthropic:` key, and add any `excludes` it needs there as well. Keep this file distinct from `src/main/resources/config/config.yml`, which carries the rule's default `active: true` entry. Editing `config/detekt/detekt.yml` is the fourth of five steps for adding a rule to the `anthropic-java-detekt-rules` module in anthropics/anthropic-sdk-java. What remains afterward is a test in `AnthropicRulesTest.kt`, then running `./scripts/detekt-baseline` and committing the updated baselines.